**Routing different task types within one Agent Skill**

Making a new .docx file and changing an existing one call for different steps. An Agent Skill on Claude Platform can cover both by opening with a decision:

```markdown
**Creating new content?** → Follow "Creation workflow" below
**Editing existing content?** → Follow "Editing workflow" below
```

The creation branch uses the docx-js library, builds from scratch and exports to .docx. The editing branch unpacks the document, modifies the XML directly, validates after every change and repacks at the end. Branching like this is the conditional workflow pattern.